**Code review nit: a teammate set `AllowPackageManagers` and `AllowMcpServers` on every environment. Necessary?** Most of our Claude Managed Agents jobs don't install anything or talk to MCP servers.

Those jobs can drop both. In the beta C# SDK, an environment's network settings go in the `Config` of `client.Beta.Environments.Create`, as a `BetaCloudConfigParams` whose `Networking` is a `BetaLimitedNetworkParams`. The options `AllowedHosts`, `AllowPackageManagers` and `AllowMcpServers` should stay unset unless a job requires them:

```csharp
using Anthropic.Models.Beta.Environments;

var environment = await client.Beta.Environments.Create(new()
{
    Name = "review-env",
    Config = new BetaCloudConfigParams { Networking = new BetaLimitedNetworkParams() },
});
```

Keep the teammate's settings only in the environments whose work actually calls for package managers or MCP servers.